The `/goal` command in Claude Code accepts a completion condition, which is a statement of what must be true for the work to count as finished. All tests passing is one such condition. Once the command is run, Claude keeps looping across turns and continues working until the condition is true. The condition is written directly after the command, as in this example from Anthropic's Claude changelog:

```
/goal the tests pass
```